**Mobile app, laptop browser: any harm in finishing the login elsewhere?**

*Our mobile app waits for a Sign in with Claude result. Typing on phones is annoying, so I'd love to email users a link they can open on a laptop.*

There is harm: someone else can end up signed in as your user. Any app that waits for the result of a sign-in has to complete that sign-in on the device running the app. The rule covers mobile, desktop, and CLI apps, and anything else that waits in the same way.

For your design, that means the sign-in completes on the phone that runs your app, and the emailed laptop link has to go. Sign in with Claude is a Beta Service, and its behavior can change during the beta.